In the Python signature `generate_report(data, format="markdown", include_charts=True)`, the output format and the inclusion of charts are both settings that can change. Offering Claude this function as a template to customize fixes the general shape of the work without fixing every detail. The approach suits tasks with a pattern that the author prefers, tolerance for some variation, and behavior that depends on configuration. Agent Skill authors call instructions written as pseudocode or parameterized scripts medium freedom.